Test results, not guesses, should decide when to change how much Claude reasons. Until your own tests show thinking that runs too long or too short, keep adaptive thinking at its default, where the request and the model's default effort determine the amount. One case has a dedicated tool on Claude Platform: when a cached conversation needs a different thinking depth midway through, per-message effort is the feature to use.